A QA engineer, Tomás, checks what each helper agent says when it finishes a test run. He parses transcript files to get the closing text, and he keeps a global dictionary to remember which helpers were already sent back to work.

Both workarounds are unnecessary in the Python Agent SDK (`claude-agent-sdk`). A hook callback registered for the `SubagentStop` event receives a `SubagentStopHookInput`. Its boolean `stop_hook_active` is `True` when the subagent is already continuing because of a stop hook. Its `last_assistant_message` holds the text of the subagent's last message. That second field is optional, so Tomás reads it with `.get()`, while `stop_hook_active` is required and can be indexed directly.

```python
from typing import Any
from claude_agent_sdk import HookContext


async def check_final_words(
    input_data: dict[str, Any], tool_use_id: str | None, context: HookContext
) -> dict[str, Any]:
    if input_data["stop_hook_active"]:
        return {}
    print(input_data.get("last_assistant_message", "(no text)"))
    return {}
```